Members of a choir message an agent that checks rehearsal dates, drafts notices and can email all 200 singers. A sent email cannot be recalled, so the developer wants a checkpoint on that action without holding up the rest.

Approval of risky actions in Claude Managed Agents (beta) is controlled by `permission_policy`, set on each tool (`permissionPolicy` in Java and PHP, `PermissionPolicy` in C# and Go). The recommended value for most tools is `auto`. Choose `always_ask` instead in either of two cases: you cannot undo the tool's changes outside the sandbox, or relayed end-user text alone should not make it run.

The mass-email tool meets both tests, since sending is irreversible and one member's message should not trigger it. It gets `always_ask`, while the date lookup suits `auto`.